An engineering lead named Priyanka wants the quickest possible chat agent but would like a little more accuracy than the top-ranked configuration gave. Statistical ties give her room. In the chat agent ranking of the Claude latency optimization cookbook (November 2, 2026), sorted by median (p50) seconds per task, the fastest setting was Opus 5.5 at low effort with fast mode, prefetch and bigger pages, at 2.3s and 96.9%. Two others were tied with it because the difference was not significant: Opus 5.5 low with fast mode plus prefetch (97.7%, 2.4s), and Opus 5.5 medium with fast mode plus prefetch and bigger pages (97.9%, 2.4s). Either one scored higher with no significant loss of speed on that eval. All eight of the fastest settings that met the 95% bar were Opus 5.5 with fast mode, so her shortlist stays within that model.